Hostname resolution inside Claude Managed Agents (beta) sandboxes on GKE depends on the `cma-sandboxes` values file matching the cluster's DNS. A freshly created Standard cluster defaults to kube-dns with NodeLocal DNSCache, and there the chart installs without complaint while lookups fail, unless the file contains:

```yaml
gke: {dns: nodeLocalCache, kubeDnsUpstreamIP: <address>}
```

Autopilot clusters, and any other cluster on Cloud DNS with or without the cache, need `gke: {dns: cloudDns}` instead. Only kube-dns without the cache can leave out the top-level `gke` setting.